The Enterprise billing overview is one of the planning resources on Claude Academy's "Set up and govern Claude Code" page. It explains two things about a Claude Enterprise plan: how usage is metered and how that usage is invoiced. It applies to organizations on the Enterprise plan.